A used-car marketplace interrupts its photo-captioning job when a manager wants to rethink the wording. The team assumes the clock has stopped and plans to pick the work up after a three-day trade show.

The job is a dynamic workflow run in Claude Managed Agents (beta), a run that the agent starts for work with many pieces. A run has a lifetime of 24 hours by default, and a pause, whether from an interrupt or the session budget, might not stop that lifetime from passing. A run that outlives it ends with `result.error.type: "timeout_error"`, so three days of waiting can end this one.

Client code can't set the lifetime. The agent can give a run a shorter one. To resume a run that an interrupt paused, send a `user.message` asking the agent to resume, and do so before the lifetime runs out.